Whenever an AI answer disappoints him, the owner of a used bookstore resends the same question and hopes for better luck. He is researching whether to sell online, and the replies keep coming back equally broad. Claude Academy's AI Fluency for Small Businesses course teaches that the Description-Discernment loop, in which a person describes a need, judges the response and describes again, is iterative. What he learns from each response should be used to refine his next prompt. If the first reply assumes he sells new books, he has learned that his prompt never mentioned used stock, and the second prompt says so. If the second reply raises a cost he hadn't considered, the third prompt asks about that cost.